A student runs an intake on an afternoon when the clinic's legal research tools can't be reached from her session. Afterward her professor looks for a large warning at the top of the write-up, finds none, and wonders where that fact was recorded.

The `/legal-clinic:client-intake` skill in Anthropic's claude-for-legal legal-clinic plugin puts it in one specific place. A research connector is a tool, such as CourtListener, whose results can supply citations during the conversation. When no research connector is reachable for the session, the skill tells Claude to record that in the **Sources:** line of the reviewer note, which is described under `## Outputs` in the plugin's CLAUDE.md. It also says not to emit a standalone banner.

The professor should read the Sources line. Individual citations still carry their provenance tags, for which the default is `[model knowledge — verify]`.